An administrator who looks after one organization at `platform.claude.com` and another at `claude.ai` needs to learn only one routine for changing their management keys: create, switch, delete. In the Claude Console organization, the new key is a Console Admin API key and the old one is deleted at https://platform.claude.com/keys/admin-keys. In the Claude Enterprise organization, the new key is an Enterprise Admin API key, made in claude.ai, and the old one is deleted at https://claude.ai/admin-settings/api-access. Either way, confirm that calls succeed before deleting.